**Under SEP-1686, who decides whether a request runs as a task, and who checks on it?**

The work is split between the two sides. SEP-1686, the MCP tasks proposal created 2025-10-20, calls its model application-driven. The receiver, meaning the party that handles the request, keeps tight control over which requests support task-based execution (possibly none) and manages each task's lifecycle. The requestor, meaning the party that sends the request, has two jobs: adding task information to its requests, and polling for the results of those tasks. A requestor therefore cannot make a request run as a task if the receiver does not offer that. The proposal is a historical record of the experimental feature in the `2025-11-25` MCP specification.